**Q: What's a safe way to list an agent's sessions mid-pause? Our Ruby script blows up on the status field. (Self-hosted Claude Managed Agents.)**

During a pause, every session that hasn't ended returns `status` (`Status` in C# and Go) as an object shaped like the agent's status, where a string would normally be. Reading it can raise an error in the C#, Java, PHP, Ruby and Rust SDKs. This Python SDK code reads it safely:

```python
client = Anthropic()

agent = client.beta.agents.retrieve("agent_local_011CYm1BLqPXpQRk5khsSXrs")

for session in client.beta.sessions.list(agent_id=agent.id, include_archived=True):
    print(session.id, session.environment_id, session.status)
```

Run it as an administrator if you need the complete list, because only an administrator sees all of the agent's sessions.